**Q: New to Zoom OAuth here. I keep seeing names like `recording:read`, `recording:write:admin` and `recording:master`. What do the endings mean?**

In Zoom's classic OAuth scopes for Phone SMS, Phone voicemail and Recording, the suffix tells you whose data is covered and whether you can change it. This is how the Zoom plugin's `classic-scopes.md` reference, in Anthropic's `knowledge-work-plugins` repository, describes them:

- `:read` views your own data.
- `:write` views and manages your own data.
- `:read:admin` views data for all users.
- `:write:admin` views and manages data for all users.
- `:master` views and manages subaccounts' data.

So `recording:write:admin` reads "View and manage all user recordings", while `recording:master` reads "View and manage sub account's user recordings".